A hotel concierge agent on the Claude API keeps a "seconds used" line at the top of the conversation and overwrites it before every call. The prompt cache, which depends on the start of the request matching what was sent earlier, stops helping. Rewriting earlier content changes the prefix, so the cached copy no longer matches. The clock should move to the end instead. Append the elapsed time, shown against the limit if there is one, after the newest user message, and never edit anything already sent. Each turn then adds text at the end while the cached prefix still matches. The clock is a signal that nothing enforces, so it won't hold when a call stalls; a task timeout in the application's code covers that case.